Darnell builds an internal agent host for a logistics firm. Some server requests come back asking for more input, and after the dispatcher answers, his host sends the request again and gets a final result. He is tempted to save that final result and hand it out the next time the same request is made.

The Model Context Protocol (MCP) specification, version 2026-07-28, forbids this. The retry is part of the multi round-trip requests mechanism, and results of requests that carry `inputResponses` or `requestState` must not be cached. The reason lies in the cache key: MCP identifies a cached response by its method and the parameters that affect the result, and these retried results depend on inputs that are not part of that key. Darnell's host should check each outgoing request for either field and skip storing the result when one is present.